Claude can build an Excel progress tracker as a follow-up to an exercise routine it has created. The spreadsheet can have columns for the date, each exercise with its sets and reps, pain level before and after on a 1-10 scale, notes about how the session felt, and any modifications made. A summary sheet can calculate weekly totals and show progress trends over time. The log makes patterns easy to see and progress easy to share with a physical therapist.